# Looking for bugs, asking about bugs, fixing bugs: Claude Fable 5.1 in a coding agent

Bugs raise three separate questions when Claude Fable 5.1 works on code, and each has its own answer.

**May the model look for them?** It may. Finding vulnerabilities in source code is permitted. Claude Fable 5.1 does run safety classifiers, and they occasionally block a benign request, which then comes back with `stop_reason: "refusal"`. Such mistakes occur less often than they did with Claude Fable 5's classifiers at launch, but they have not disappeared.

**How should the request be framed?** Three situations raise the chance of a mistaken block. The first is compile-check wording: "Does this program compile without errors?" is better asked as "Are there any bugs in this program?" The second is a programming language that few people use. Tell the model what the language is and how it works, for instance by giving it access to the language's documentation. The third lies in the agent's tools. A tool that puts base64-encoded data into the model's context can trip a classifier, and Anthropic recommends removing such tools.

**Should it fix a bug that it meets while building something else?** Under Anthropic's scope prompt, usually not. The relevant sentences read:

```text
If, while working or testing, you find a pre-existing bug, a performance concern, or behavior the task doesn't mention, don't fix, optimize or extend it in this change unless the requested behavior cannot work without it; report it as a follow-up in your summary.
```

```text
This is about extras only: implement every behavior the task asks for, completely.
```

Suppose the task is to add sorting to a list view and the model spots a faulty date label nearby. The label goes into the summary as a follow-up. If the fault made sorting impossible, fixing it would belong in the change.